Embedding and contextualization are the second and third stages in which a Claude model, such as "claude-haiku-4-5", processes an Anthropic API request. Embedding converts each token (a chunk of the input text) into a long list of numbers that represents all possible meanings of that word, like a numerical definition capturing semantic relationships. Contextualization then refines each embedding based on the surrounding words to determine the most likely meaning in context.